**Q: We use Notion, Figma, and Atlassian tools all day. Has anyone already made Claude skills for those, or do I start from scratch?**

Ready-made ones exist. Claude's Skills Directory features partner skills, which are professionally built skills from partners such as Notion, Figma, Atlassian, and others. A skill is a folder of instructions, scripts, and resources that Claude loads for a specialized task.

Partner skills are designed to work with each partner's MCP connector. MCP (Model Context Protocol) connects Claude to external services and data sources, so the Notion skills, for example, are meant to pair with the Notion connector. Together, the skill and the connector enable integrated workflows.